**How to approve subagent tool calls in a Claude Managed Agents session (Python)**

In a multiagent session of Claude Managed Agents (beta), a coordinator delegates to subagents that run in their own threads. A subagent sometimes needs your client: a tool call pauses for approval under `always_ask`, or under `auto` when no determination was made, or a custom tool needs a result. Each such request is cross-posted to the primary thread, with `session_thread_id` naming the thread it came from. Watching the session stream is therefore enough.

1. Keep a set of IDs you have already confirmed in this session.
2. For each tool-use event, check whether `evaluated_permission` is `"ask"` and the ID is new.
3. Decide, send the confirmation, and record the ID.

```python
# confirmed is a set kept for the whole session
# inside the stream loop, for each tool-use event:
if event.evaluated_permission == "ask" and event.id not in confirmed:
    client.beta.sessions.events.send(session.id, events=[{
        "type": "user.tool_confirmation",
        "tool_use_id": event.id,
        "result": "allow" if approve(event) else "deny",
    }])
    confirmed.add(event.id)
```

You write `approve()` yourself. It can ask a person or apply a rule of your own, and it should deny when nobody is attending.

The reply carries no `session_thread_id`. The server routes it using `tool_use_id`. A custom tool is answered through the same send call with a `user.custom_tool_result` event, which is routed by `custom_tool_use_id`.

Timing matters when async tools are in use: answer every call at its own event instead of waiting for an idle event.